**Counting tokens and identifying callers on Bedrock from Java**

Counting tokens through the Bedrock client of the Anthropic Java SDK became possible with version 3.24.0, dated 2026-12-16. The release before it, 3.23.0, carries the same date and added two caller types, one for an IAM user and one for a root user. Both changes apply to Amazon Bedrock.